Batch candidates, in a Claude API cost profile, are pieces of work that no user is waiting on. The profile identifies them by asking about latency tolerance: does a person wait on every response, or can part of the workload batch? Batch processing counts as a free win, meaning it lowers spend without lowering output quality. It does add latency, so when response time also matters, the review reports seconds beside dollars.